Lars is a market analyst who wants Claude to gather pricing from many sites while he sits in a two-hour meeting, without pausing for his approval at each one.

The **Auto** permission mode in unified Claude (chat and Claude Cowork in one conversation) fits this. In Auto, Claude keeps working without stopping to ask about each step, and automated safety checks run before most of its actions. On web or desktop, he sets it from the **Manual** or **Auto** control at the bottom of the message box.

Lars should know two things first. Connector tools, the actions Claude takes in connected apps, can run without asking in Auto even when set to **Needs approval**, unless a check flags the action. Also, Auto can be the default on Pro, Max, Ultra, and Team plans, so he should check the setting before starting any task.